**Why does the example plugin's connector fail in Claude Code?**

*I built the sample `expense-reports` plugin with its `.mcp.json` file, and Claude says it can't reach the server. Did I break something? How do I even check?*

Type `/mcp` in the Claude Code session where the plugin is loaded. That command shows the connection state of the plugin's MCP server, the remote service that supplies the tools your skill calls.

With the sample plugin, a failure is expected. Its `expenses` server points at `mcp.example.com`, a placeholder address where no server exists, so `/mcp` lists it as failed. When the skill calls that server's tools, Claude reports that it can't reach the server. Put your own server's URL in `.mcp.json`, or leave the file out if your plugin has only a skill.